"It says Off, so why do my sessions keep appearing on my phone?" asks Tom, a backend developer who has never touched that control. In Claude Desktop, when the Remote Control dropdown or the **Connect new sessions to Remote Control** switch shows **Off** or **Only start new sessions** and neither was ever changed, Desktop has no saved choice. Remote Control, which shows sessions on other signed-in devices, then follows `remoteControlAtStartup` from user or managed settings.

Tom sets the key to `false` in `~/.claude/settings.json`, which also stops terminal sessions from connecting automatically:

```json
{
  "remoteControlAtStartup": false
}
```

Where managed settings set that key to `true`, he sets `disableRemoteControl` to `true` in the same file instead. A session already connected when he saves that setting can stay connected until he turns Remote Control off for it.